**Q: If I swap the old MCP beta header string for the newer one, am I done migrating?**

The header is step one of two. To leave the deprecated `mcp-client-2025-04-04` version of Claude's MCP connector (a beta Messages API feature for remote Model Context Protocol servers), change the beta header to `mcp-client-2025-11-20`. Then move tool configuration out of the server definition: delete `tool_configuration` from the `mcp_servers` entry and describe it as an MCPToolset object, of type `mcp_toolset`, in the request's `tools` array.

A server that previously had all tools enabled becomes:

```json
{
  "mcp_servers": [
    {
      "type": "url",
      "url": "https://mcp.example.com/sse",
      "name": "example-mcp",
      "authorization_token": "YOUR_TOKEN"
    }
  ],
  "tools": [
    {
      "type": "mcp_toolset",
      "mcp_server_name": "example-mcp"
    }
  ]
}
```

The `mcp_server_name` value matches the server's `name`.